The math-olympiad skill, in its computation bounds for deep mode, warns never to compute doubly-exponential objects exactly. Its example, recorded as the "bug #8 lesson," is the recurrence from problem A6, b_{n+1}=2b_n²+b_n+1, for which the skill says b_99 has about 10^{2^98} digits. It offers three alternatives: work in ℤ/2^m, track only the valuation v_p(·), or prove the recursion modulo the quantity you care about.